**Q: My read is that even with self-hosting available, Anthropic would still steer a typical enterprise toward hosted Claude Code. Have I got that right?**

You have. When Anthropic announced self-hosted environments for Claude Code in public beta on Aug 6, 2026, it said: "For most enterprises we still recommend the hosted offering, which leaves you nothing to run or maintain." The hosted offering runs sessions on Anthropic's infrastructure, while a self-hosted environment runs them on infrastructure your organization owns, inside your network. Anthropic's reason is operational: the hosted route gives your organization nothing to operate, whereas self-hosting needs a team to own setup and upkeep. Anthropic reserves self-hosting for teams whose network, tooling, or compliance requirements call for it.